`client.user_profiles` is a top-level accessor in the Python SDK for the Claude API, and it is where user profiles (records of end customers for request attribution) are created. It does not sit under `client.beta.organization`, the accessor for the Admin API, because user profiles are a separate API.

```python
profile = client.user_profiles.create(
    name="Example Corp",
    access_type="passthrough",
)
```

The credentials differ as well. The `/v1/user_profiles` endpoints take a Developer API key or a token with the `workspace:developer` scope, from a person or service account with the developer role or higher, and not an Admin API key.